Real-time monitoring of console logs is one way for an AI assistant like Claude to observe a web page in a browser. Others are extracting DOM (Document Object Model) content, querying elements, and taking a screenshot of either a page or a specific element. All of these capabilities are key features of Kapture Browser Automation, a Claude marketplace plugin that uses Chrome DevTools.